**The project builds fine in the sandbox until the agent bumps one transitive Go dependency hosted on a small vanity domain. Then `go.sum` can't update. What changed?**

The old version was already in `go.sum`, and a version recorded there needs no checksum lookup. The new one does. In a Claude Managed Agents (beta) sandbox with `limited` networking, a Go module whose host isn't on Anthropic's list of well-known public module hosts gets reduced service, and that applies to dependencies too. `sum.golang.org` returns a 404 error for it, so Go can't add the entry to `go.sum`. `proxy.golang.org` also returns only versions it has already cached. The workarounds are `GOPRIVATE` or `GONOSUMDB`, which skip verification against `sum.golang.org` and suit only trusted hosts.